**I'm new to the hillclimb eval report. My transcripts have `role` and `content`, but where would the tool's name or the model's reasoning go?**

Both have their own optional fields. In the hillclimb state schema (v2), which describes the eval data rendered into `report.html`, one transcript entry is called a `Turn`, and it accepts three optional fields beyond `role` and `content`. Put the tool name in `name` on `tool_call` and `tool_result` turns. Put the assistant's extended thinking in `thinking`, which the report shows as a collapsible block. The third field, `attachments`, is an `Attachment[]`, a list of artifacts tied to that turn.

```json
{
  "role": "assistant",
  "content": "The total is 42.",
  "thinking": "Add the two columns, then check the sum."
}
```